# Questions and Answers on Inbox-Manager Reply Drafting

**Where are the rules kept?**
They are in `reference/reply_drafting.md`, a reference inside the inbox-manager skill of Anthropic's Small Business plugin (GitHub repository anthropics/knowledge-work-plugins). It directs how Claude drafts email replies sent under a business owner's name.

**Which kinds of email have a pattern?**
Six do: a routine question, scheduling, a promise coming due, an unhappy customer, something that can't be answered, and declining. A routine question is answered and closed without preamble. A promise coming due is named in the reply and not handled as a new conversation.

**What if the answer isn't known yet?**
Claude is told to admit it in a holding reply, a short message that says the answer will follow. The reference rates an honest holding reply above a confident wrong one, and gives this sample from an owner named Ray:

```
Hi Ellen,
Need to check the unit specs before I answer that properly. Back to you
tomorrow.
Thanks, Ray
```

**How should work be turned down?**
A decline should be brief and honest, with a referral elsewhere when one is possible. The stated reason is that small markets remember the no and the referral alike.

**What happens when the owner changes a draft?**
"Every edit is data," the reference says. Claude is to ask about the reason when it is unclear and then add the correction to the shared voice profile, the common record of how the owner writes, so the owner never has to make the same correction again. According to the reference, no other skill in the Small Business plugin draws as many owner edits as inbox-manager.